**I've integrated plenty of APIs, and step one is always generating a secret key. With the Claude API there's no way around that either, right?**

There can be a way around it. A Developer API key, the secret that lets code call Claude, is one way to authenticate to the Claude API, but some authentication methods don't use a key at all. Before you create one out of habit, look at "Choose your path" on the Authentication page of the Claude Platform docs, which helps you pick a method that works without a key. If a key does suit your project, you create it in the Claude Console on the API keys page.